**What's `transcripts_storage` for, and what value goes in it?**

It sends a workspace's Transcripts and Safety Cases to your customer-owned bucket under Enterprise Frontier Safeguards (EFS, in beta). The Admin API field `inference_data_privacy.transcripts_storage` is the Claude Console's **Safety Case and Transcript storage**. Set it to type `external` with the same ID as `safeguards_storage`, and use a bucket that can receive these files. Both storage fields can share one request, as in these Python settings:

```python
inference_data_privacy = {
    "safeguards_storage": {
        "type": "external",
        "external_storage_id": "estrg_01SDCCSbTxrXDpWc1phhtcfK",
    },
    "transcripts_storage": {
        "type": "external",
        "external_storage_id": "estrg_01SDCCSbTxrXDpWc1phhtcfK",
    },
    "human_review": {"type": "disabled"},
}
```

If a check fails on either storage field, Anthropic stops the whole request.